**Stopping desktop clutter from coming back**

One cleanup helps, but new files keep arriving and can pile up again if they have no agreed place to go. What keeps things tidy is a set of folder conventions simple enough to maintain, for instance a Downloads folder plus a basic system for where new files belong. Claude can set this up on request. After it organizes your desktop in a Claude Desktop task, send a follow-up message asking for that folder and that system.